# Five mistaken assumptions about the self-hosted Agent Proxy

The Claude Code self-hosted Agent Proxy is the HTTPS proxy that runners and their sessions connect to. Each assumption below is followed by its actual behavior.

**"My Console API key is my own organization's key."** A session runs in your claude.ai organization, and your Claude Console keys are treated as belonging to another one. A program in a session that calls the Claude API with another organization's key can receive a 403.

**"The claude.ai setting for API keys from other organizations covers this."** Sessions behind the proxy are outside that setting's reach. The proxy has its own list, the `SELF_HOSTED_AGENT_PROXY_EXTRA_ALLOWED_ORG_IDS` environment variable, which should hold only organizations you control, because every session can send data to them.

**"A rejected Agent Proxy key always stops the start."** Only when `claude self-hosted-agent-proxy run` must download the proxy does an expired or mistyped key, or an unsupported version, exit with status 78. With the proxy already downloaded, the sign of a refused key is a 503 from `/readyz` on the health listener.

**"Sessions need the interception CA's private key."** The proxy does the signing: it uses the interception certificate authority to sign a certificate for every host that a session reaches. What sessions trust is the CA's certificate.

**"A low port means running as root."** The proxy needs no root. Under systemd, run `sudo systemctl edit agent-proxy` and add `AmbientCapabilities=CAP_NET_BIND_SERVICE` to listen on a port below 1024.